**A newly added MCP prompt and Claude Code sessions**

A new MCP prompt, a saved message just added to an MCP server, calls for a fresh Claude Code session before you use it. Once the prompt is on the server, start a new session. Then type `/` to open the list of commands, pick the prompt, and type its argument value after it, such as a date for a meeting-booking prompt.